**Q: I'm new to the admin side of Claude Enterprise. What kind of key do I need before my script can delete a Plugin?**

You need an Admin API key that carries the `write:plugins` scope. That is the accepted credential for the Delete Plugin endpoint of the Claude Plugins API, `DELETE /v1/organizations/plugins/{plugin_id}`. Both parts matter: the key type (Admin API key) and the scope (`write:plugins`). Pass the key as a bearer token:

```bash
curl https://api.anthropic.com/v1/organizations/plugins/$PLUGIN_ID \
    -X DELETE \
    -H 'anthropic-version: 2026-10-21' \
    -H "Authorization: Bearer $ANTHROPIC_API_KEY"
```

Here `$ANTHROPIC_API_KEY` holds the Admin API key. The Plugins API is limited to Claude Enterprise organizations, and it is unavailable to Claude Platform (Claude Console) organizations and to organizations with HIPAA readiness enabled.